The `anthropic_beta_telemetry_destinations` data source of the Anthropic Terraform provider (public beta) accepts three arguments, all optional. `betas` is a list of strings sent in the `anthropic-beta` header, in addition to the values in the provider's own `betas`. `max_items` is a number that caps how many items are fetched, and leaving it unset or setting it to 0 fetches all items. `workspace_ids` is a list of strings that filters the destinations by workspace.